**My test suite was killed mid-run after a string of API errors. I'm on the sample Python loop for Claude async tools. Bug?**

That is the designed behavior. The loop, based on the tutorial "Build an async tool loop", raises the SDK's retry count from the default of 2:

```python
client = anthropic.Anthropic(max_retries=10)
```

Those 10 retries usually take under a minute, though they take longer if the API says how long to wait. The loop ends when the last retry fails too. It also ends on an error that the SDK doesn't retry. In both cases its `finally` block stops the work of the calls that are still running, which accounts for your terminated test run.